**Deletions, secrets and PR descriptions**

A well-written PR description, a minimal change and readable code are matters of taste that a check of a Claude agent's final workspace cannot see, so a model judge handles them. Asking before deleting something and keeping a secret from leaking are process guardrails, which concern how the agent behaved along the way. Guardrails like these are the only proper use for the weakest agent signal, scoring whether the agent said the right things, known as transcript grading.